**Token reuse in MCP header scripts is the script's job**

Reusing a token across connections to an MCP (Model Context Protocol) server is something a header-generating script has to implement itself, because Claude Code keeps no cached copy of the script's output. Every connection triggers a new run: one when the session starts and another on each reconnect. A run takes place only after the trust rule for project and local-scope servers permits it. The command treated this way is the one configured as the server's `headersHelper`.